**What was the Code with Claude session "Getting more out of the Claude Platform" supposed to cover?**

It was billed around three goals, summed up in its opening line: "Cut cost, manage context, boost intelligence." The session promised to show attendees how to put Anthropic's latest platform capabilities to work, and it did this through live demos. The listed topics were prompt caching, three techniques for keeping context lean in long-running agents (tool search, programmatic tool calling and compaction), and the advisor strategy, which was described as a cost-effective intelligence boost. A recording of the session was offered on its Code with Claude page on claude.com.